**Q: FFmpeg in anthropics/skills: BSD, same as imageio-ffmpeg?**

No. In `THIRD_PARTY_NOTICES.md`, the attribution file of Anthropic's anthropics/skills repository, FFmpeg 7.0.2 is listed under the GNU General Public License v3.0, with the line "Copyright (c) 2000-2024 the FFmpeg developers". The package imageio-ffmpeg 0.6.0 is a different component, and it is the one listed under the BSD 2-Clause License. The FFmpeg entry also gives a location for its source code, https://ffmpeg.org/releases/ffmpeg-7.0.2.tar.xz, and is followed by the text of GPL version 3.